`sessionStore` is a TypeScript Agent SDK option that takes a `SessionStore` and mirrors session transcripts to an external backend, which lets another host resume those sessions. It is `undefined` by default. A companion option, `sessionStoreFlush`, picks the flush mode for the store and accepts `'batched'` or `'eager'`, with `'batched'` as the default. `sessionStoreFlush` is in alpha, and it is ignored unless `sessionStore` is set.

```typescript
const options = {
  sessionStore: myStore, // your SessionStore
  sessionStoreFlush: "eager",
};
```